**Sign-in and code belong on the same side of a Windows machine**

For code to find the sign-in you completed with the `ant` CLI on a Windows computer, run it where you signed in. This matters because the CLI, which Claude Managed Agents self-hosted sandboxes (beta) use for the prebuilt worker, session creation and queue stats, can be installed on Windows with `curl -fsSL https://platform.claude.com/install/ant.sh | sh` inside a Linux layer. If the sign-in happened there, your code should execute there as well. That layer is Windows Subsystem for Linux, or WSL.